**Need a curl one-liner to pull a Claude API user profile.**

Set `USER_PROFILE_ID` to the profile's ID, which begins with `uprof_`, and set `ANTHROPIC_API_KEY` to your key. Then run:

```bash
curl https://api.anthropic.com/v1/user_profiles/$USER_PROFILE_ID -H 'anthropic-version: 2026-10-21' -H "Authorization: Bearer $ANTHROPIC_API_KEY"
```

This calls Get User Profile, a `GET` endpoint from the beta part of the Claude API reference. The key travels as a bearer token in the `Authorization` header, and `anthropic-version` is set to `2026-10-21`. A 200 response contains the profile as JSON. This host is for direct calls to Anthropic; Claude Platform on AWS and Google Cloud (Anthropic managed) use different URLs and credentials.